**Picking an identity to change customer-held storage settings**

A person or an automated job can both change which key and bucket are set on an end customer's user profile. What matters is the role: the user or service account behind the access token has to be an admin in the platform's own Anthropic organization. Should the attempt produce a 404 response, the next step is a question to the Anthropic account team. These rules govern the data controls API, a beta part of Enterprise Frontier Safeguards (beta) for platforms serving Claude on Claude Models on Google Cloud (Google managed).